`bin/` is the folder through which a Claude Code plugin ships a command-line tool. While the plugin is enabled, Claude Code adds this folder to the `PATH` of the shell it runs commands in. Claude, or a skill's instructions, can then call the tool by name, and the user installs nothing. With this executable saved in `bin/` as `hello-plugin`, Claude can run `hello-plugin` as a command:

```bash
#!/bin/bash
echo "hello from my-plugin"
```